**With a cheap worker doing the reading in Managed Agents, what's left for the lead? And when would it still spawn itself?**

The lead holds on to verification and the final synthesis. In the lead/worker pattern of Claude Managed Agents (beta), the larger model, for example `claude-opus-5-6`, spends its tokens on planning, checking and combining, while a worker on a model like `claude-haiku-5-5` does the bulk reading.

A copy of the lead, available through the roster entry `{"type": "self"}`, has the same model, system prompt and tools but cannot delegate further. Reserve it for a sub-analysis that needs the lead's full capability. State this in the lead's `system` prompt: "Keep verification and the final synthesis for yourself; spawn a copy of yourself only for a sub-analysis that needs your full capability."